Months ago, an administrator who has since left a fintech startup experimented with a script that ran on developers' laptops during Claude Code sessions. Kwame inherited the role and is about to let everyone update Claude Code.

Before the update, he should inspect `hooks` and `statusLine` in the JSON on the Enterprise Admin Console's **Claude Code** page, found at **Organization settings > Products > Claude Code**. These two settings run commands on the developer's computer, and Claude Code doesn't ask the developer first. Apart from them, no setting in that JSON can run a command.

Old values are live values here: anything already saved for `hooks` or `statusLine` applies as soon as a developer has Claude Code 2.1.336 or later. Kwame needs to check the JSON on the **Claude Code** page and also the JSON in each group's policy.